**Startup checks for upgrades from 0.17.0 or earlier**

The startup checks in the new self-hosted Claude Managed Agents release reject three settings that a 0.17.0 or earlier deployment may carry:

* An `issuer_url` that begins with `http://`. The quickstart's mock sign-in provider is exempt.
* A server API key still set to the sample `<pick-a-strong-server-api-key>`.
* Certain unsafe `roles` entries for a shared issuer, meaning an identity provider with one `issuer_url` for all its customers.

The third check is incomplete, because some unsafe `roles` entries go undetected.